The frontend-design skill, part of the GitHub repository anthropics/claude-plugins-official, sets a default for line length in the interfaces it guides: less than 80 characters. It makes two adjustments for serif typefaces. Their lines can run slightly longer, and serif body text should be given slightly more line-height, meaning vertical spacing between lines, than a sans-serif would get.